A ticketing startup gives Claude a 400-line description of its booking API so that it can help partners write integrations. The error-handling material is near the bottom, and the developer worries that a glance at the opening lines gives no hint that it exists.

The file is a reference file in an Agent Skill, meaning extra material linked from the Skill's main `SKILL.md`. Reference files longer than 100 lines should begin with a table of contents:

```markdown
# API Reference

## Contents
- Authentication and setup
- Core methods (create, read, update, delete)
- Advanced features (batch operations, webhooks)
- Error handling patterns
- Code examples

## Authentication and setup
...
```

With the list at the top, Claude sees the full scope of available information even when previewing with a partial read. From there it can read the complete file or jump to a specific section, such as error handling patterns.